**Q: Does looking someone up with `/apollo:enrich-lead` cost anything? I don't want to burn through our Apollo credits without knowing.**

It does use credits, and the skill includes a warning for that reason. The enrich-lead skill in the Apollo plugin for Claude Code and Cowork has Claude enrich the person, meaning retrieve their contact details, with the tool `mcp__claude_ai_Apollo_MCP__apollo_people_match`. Its second step opens with this instruction: "Tell the user enrichment consumes 1 Apollo credit before calling." The notice is meant to come ahead of the call, so you should hear about the 1 Apollo credit before the match runs and not afterward.